**Q: My agent mixes server tools, the MCP connector and programmatic tool calling with a few slow tools of my own. Can I make the whole lot async on the Claude Messages API?**

You can combine them in a request, but you can't make all of them async. Server tools, the MCP connector and programmatic tool calling are supported alongside async tools with limits, and the key limit is that their own calls can't be async.

So an MCP connector call or a server tool call won't become an async call just because other tools in the request use the feature. Async tools also has specific rules on what to send when server tools are in the request, and those are worth checking before you mix the two.